Litigation is generally preferred for disputes over non-disclosure agreements, which is why a standard NDA should be free of mandatory arbitration. The jurisdiction it names should be a well-established commercial one, and the governing law should come from that same jurisdiction or a related one. That reasoning and those checks make up the tenth screening criterion, "Governing Law and Jurisdiction", in the triage-nda skill that Anthropic includes in the legal plugin of its knowledge-work-plugins repository.